A colleague who needs to open an earlier version of a review case in an Enterprise Frontier Safeguards (EFS) bucket for Claude requires more than ordinary read access. The basic set, placed in that person's IAM policy, is `s3:GetObject` on `transcripts/` and the four review folders (`review-cases/`, `review-responses/`, `review-summaries/`, `review-notices/`), `s3:ListBucket` scoped by `s3:prefix`, and `kms:Decrypt` on the key. Since the key protects retained data as well, no other Amazon S3 folder should be opened to them. Version history takes two additional actions with the same limits: `s3:GetObjectVersion` and `s3:ListBucketVersions`.